**When `/effort` is overridden but `/model` wins in Claude Code**

Typing `/model` in a Claude Code session, or launching with `--model`, takes priority over a model named in the `ANTHROPIC_MODEL` environment variable. Effort works the opposite way. If `/effort` or `--effort` doesn't seem to change anything, check whether `CLAUDE_CODE_EFFORT_LEVEL` is set, because that variable has priority over both. Whether a flag or command outranks an environment variable depends on the feature involved.